After Yusuf's developers signed in through the company's self-hosted server, some restrictions he had deployed to their laptops seemed to stop mattering. He had updated both the settings file and the Mac configuration profile.

The server is Claude apps gateway, and for most keys a Claude Code client signed in to it uses the gateway's remote managed settings over both the OS policy and the managed settings file. Yusuf therefore mirrors three things into the gateway policy's `cli` or `code` key: the `allowManaged*Only` locks, the allowlists they govern, and the `parentSettingsBehavior: "merge"` opt-in, which lets apps that launch Claude Code pass their own settings.

He leaves `forceLoginMethod` and `forceLoginOrgUUID` out of the gateway's `managed` block, since some signed-in sessions exit at startup otherwise. He also keeps the managed settings file deployed for clients that don't connect to the gateway.